# Version checklist: console fields that depend on the Claude Code release

Several Enterprise Admin Console fields under **Organization settings > Desktop 3P** depend on the version of Claude Code in the developer's terminal. Check installed versions against this list before relying on a field.

**2.1.335 or later: Allow local MCP servers (Connectors).** With the switch off, Claude Code doesn't start the local (stdio) MCP servers that developers, projects, and plugins add, and that includes plugins from your **Plugin marketplaces**. Servers at a URL, `localhost` included, fall outside the switch. A local server from developer or project settings that is already running stays up until the session ends.

**2.1.339 or later: Built-in tool policy (Capabilities).** A call matching an `ask` entry prompts the developer, or is refused where nobody can answer, as in `claude -p`. Entries marked `allow` do nothing in the terminal.

**2.1.339 or later: Telemetry attribute length limit (Telemetry & updates).** The value becomes the content length limit and replaces one set by the developer or the computer. While it's set, prompts, `tool_parameters`, and tool errors are unlimited in length, even if the computer sets a limit. Earlier versions ignore the field.

**After 2.1.358: Code only web tools (Capabilities).** **Disabled built-in tools** keeps Claude from using the tools you list, but 2.1.358 and earlier don't remove a web tool set to **Code only**.

**2.1.359 or later: Enable tool search (Capabilities).** At a gateway, Claude Code uses MCP tool search unless this is off.

Two neighboring **Capabilities** fields belong in the same review. **Skip WebFetch domain check** skips the domain safety check, and **Disable bundled skills and workflows** turns off the bundled skills and workflows.